Run is the production phase of the `openshell-policy` quickstart (anthropics/claude-quickstarts), and it asks "Is it held to what we agreed?" Proposals, the mechanism by which an agent requests a new network rule, are off, so a blocked agent stays blocked and says so. The starting policy is frozen: a reviewed commit, proved in CI, is how it changes. Two services operate, the dispatcher and the audit collector, while the reviewer only answers "no".